**Why the Enterprise Admin Console rejects an `Authorization` header**

An administrator of Claude Desktop on third-party (3P) who tries to save an `Authorization` header among the telemetry routing headers in the Enterprise Admin Console is refused, because the console won't save a credential that it recognizes there. Delivered by MDM profile, local configuration file, or the organization's own bootstrap server, the same credential is sent to the collector but left unencrypted on the device. The key involved is `otlpHeaders`. The keys meant for credentials are `otlpHeadersHelper` and `otlpAuthMode`.